**Q: Does Claude Code read a 60-page PDF in one go?**

No. With Claude Code's Read tool, Claude reads short `.pdf` files whole, but a PDF longer than 10 pages is read in ranges. Claude passes a `pages` parameter with a value such as `"1-5"`, and one read can cover up to 20 pages.

For a 60-page document, full coverage takes at least three reads: `"1-20"`, `"21-40"`, and `"41-60"`. If only one chapter matters, tell Claude which pages it spans so it can request that range. A PDF of 10 pages or fewer doesn't cross the threshold for range reads.